Hannah, who writes grant applications for local charities as a sole contractor, clicked "Upgrade plan" in her Claude billing settings and landed on a new page. She wants to finish paying without picking the wrong thing.

She is on the Claude upgrade page, at claude.ai/upgrade, and four actions complete a Pro subscription from there. First she clicks "Get Pro plan". Next she chooses a billing period, either monthly or annual. Then she enters her payment information, and finally she clicks "Subscribe". Before she confirms, she should know that Pro renews automatically at the end of each billing period by default, though she can cancel it at any time. Pro is the paid plan for individual consumers in Anthropic's supported locations.